**Claude Compliance API: role permissions are listed at the org level, something like `/permissions` straight under the organization?**

Not for role permissions. List Compliance Role Permissions is nested under a specific role, so the path carries both the organization and the role before the `permissions` segment:

```
GET /v1/compliance/organizations/{org_uuid}/roles/{role_id}/permissions
```

A request to this endpoint lists the permissions of the role named by `role_id` in the organization named by `org_uuid`. It uses the GET method, as do the two other role endpoints in the Claude Compliance API, List Compliance Roles and Get Compliance Role. Its path is the Get Compliance Role path with `/permissions` appended.